The Claude API's beta Update Slack Workspace endpoint can be called with curl to change a Slack workspace's stored Claude Tag settings. In the command below, `$ID` is the workspace identifier starting with `slws_`, and `$ANTHROPIC_API_KEY` is sent as a bearer token. The body sets `enabled` and `instructions`; settings it does not name remain unchanged.

```bash
curl https://api.anthropic.com/v1/organizations/claude_tag/slack_workspaces/$ID \
    -H 'Content-Type: application/json' \
    -H 'anthropic-version: 2026-10-21' \
    -H 'anthropic-beta: experimental-claude-tag-2026-10-21' \
    -H "Authorization: Bearer $ANTHROPIC_API_KEY" \
    -d '{
          "settings": {
            "enabled": true,
            "instructions": "Keep replies short."
          }
        }'
```